Two kinds of brand-aligned translation, one by customized AI and one verified by humans, can be requested from within Claude with a simple prompt. This is how the Claude marketplace listing for the LILT plugin describes submitting content. The promise attached to it, "ensuring the highest quality while you maintain full control," is LILT's own claim about the service.